Every Friday, a developer on a ferry-timetable app posts a chart showing how heavily the team leaned on Claude Code that week. A colleague asks whether those usage numbers disappear from Anthropic's side the same way the team's prompts do.

They might not. The team runs Claude Code under zero data retention (ZDR), which stops prompts and responses from being stored at rest after the response is returned, except where needed to comply with law or combat misuse. Claude Code is eligible for ZDR, but the coverage has a carve-out. With metrics logging enabled in Claude Code, productivity data, such as usage statistics, is exempted from ZDR and may be retained. The developer's honest answer has two parts: ZDR applies to prompts and responses, while the usage statistics sit outside it as long as metrics logging is on.